How many words fit in 1M tokens depends on which Claude tokenizer does the counting. An estimate of about 750k words holds for models that predate the current tokenizer, but it overstates capacity on the current one, where the figure is roughly 555k words (around 2.5M Unicode characters). The dividing point is Claude Opus 4.7, the model with which the current tokenizer arrived.